**Looping over what the agent produced, in TypeScript**

*I need the name, size and text of each artifact from a Claude Managed Agents session. What does the loop look like, and is there a catch?*

Run this once the turn completes:

```ts
for await (const f of client.beta.files.list({
  scope_id: session.id,
  betas: ["managed-agents-2026-04-01"],
})) {
  if (!f.downloadable) continue;
  console.log(f.filename, f.size_bytes);
  const resp = await client.beta.files.download(f.id);
  const text = await resp.text();
}
```

The catch is the `downloadable` check. A list scoped to the session also contains the input files you mounted, and that line skips them. Each entry gives you `filename` and `size_bytes`, and `download(f.id)` returns a response whose body you read with `text()`. The outputs are the files the agent wrote to `/mnt/session/outputs/`. `scope_id` needs `@anthropic-ai/sdk` 0.88.0 or newer.